**Worked example: one student's explanation across a 9–12 science lesson**

This hypothetical case follows a student through a lesson built on the high school science guidance of Anthropic's `k12-lesson-plan-creation` skill (anthropics/k12-teacher-skills).

**Launch Phenomenon (5–10 minutes).** The class observes a complex phenomenon of social or scientific relevance. With the unit driving question posted, the student writes a first mechanistic explanation alone. The room is quiet, which the skill considers productive. The teacher asks which piece of the big puzzle, meaning the unit's developing explanatory model, this lesson investigates.

**Explanation/Modeling (15 minutes).** After investigating and arguing from data, the student has a sustained task. The options include developing a mathematical model, constructing an explanation that cites quantitative evidence, or designing a solution with engineering justification. She chooses a model and submits an equation that fits her graph.

**Checking the draft.** Two requirements are unmet. The skill insists that mathematical models be explanatory, and an equation with no tie to a physical mechanism counts as calculation. She must add what each variable represents and why the relationship has that form. Her draft also ignores other accounts, and this phase requires her to acknowledge a counterclaim or alternative model.

**Formative Check.** She rereads her opening quick-write and records what was correct, what was incomplete or wrong, and which specific evidence revised her thinking.

**In the teacher's plan.** The last section, "If you adapt this lesson," comes after the exit ticket and lists the 2–3 parts the lesson relies on. Each is named as a noun phrase with a short reason drawn from three-dimensional learning. The central representation (model, diagram or data display) must appear there with one sentence on why it matters, and in this lesson that would be the mathematical model.